**In what order do I move the servers to a direct database connection?**

*First time doing this. Before upgrading self-hosted Claude Managed Agents to 0.20.0 on Kubernetes, we're swapping transaction-mode PgBouncer for a direct connection. What are the steps, and how do I know I'm done?*

After allowing 58 connections per server (29 on Docker Compose) and picking a quiet time:

1. Point the servers' connection string, `database.url` on Kubernetes, at the database itself.
2. Make that edit in the old release's files and in the new release's files, so that a rollback also connects directly.
3. Apply the change only to the release that's running now.
4. Wait for any restart to finish.
5. Start a session to check that the servers work.